Stored procedures and Turkish column comments make up most of what a database-migration tool sends to Claude. Its author knows that `tiktoken`, OpenAI's tokenizer, comes up short for Claude, so she pads every local estimate by a fifth and moves on.

That padding is based on the wrong case. The roughly 15-20% undercount applies to typical text. On code or non-English input, `tiktoken` undercounts Claude tokens by much more, and this tool's input is both. Any estimate from `tiktoken` is wrong for Claude.

The Claude API's token counting endpoint, `POST /v1/messages/count_tokens`, measures the real content. Using the Anthropic Python SDK and the model ID chosen for inference, because counts are model-specific:

```python
from anthropic import Anthropic

client = Anthropic()
sql = "SELECT ad, soyad FROM musteriler; -- aktif kayıtlar"
resp = client.messages.count_tokens(
    model="claude-opus-5-6",
    messages=[{"role": "user", "content": sql}],
)
print(resp.input_tokens)
```